**Q: I'm writing the parser for the dreams list and treating the response as a plain JSON array. Is that right for the Claude API?**

The top level is an object, not an array. The beta List Dreams endpoint (`GET /v1/dreams`) responds with two fields. `data` is the array you want: it holds the `BetaDream` objects on the current page, ordered newest first. `next_page` is either a cursor string, which you pass as the `page` query parameter to fetch the following page, or `null` when the current page is the last. Make sure your parser accepts `null` for `next_page`.